`content` and `is_error` are optional fields shared by the two tool result events of Claude Managed Agents (beta, Claude API): `user.custom_tool_result`, and `user.tool_result`, which is valid only on `self_hosted` environments. `content` is an array of text, image, document or search result blocks. `is_error` is a boolean that marks whether the tool execution resulted in an error.

```json
{
  "type": "user.custom_tool_result",
  "custom_tool_use_id": "<id of the agent.custom_tool_use event>",
  "content": [{ "type": "text", "text": "Order not found." }],
  "is_error": true
}
```